**The same Claude Opus 4.6 request with `speed: "fast"` works on our current setup but gives a 400 on Google Cloud (Anthropic managed). Why?**

Claude Opus 4.6 doesn't support fast mode anywhere. Normally, sending `speed: "fast"` to a model without fast mode support returns an error. Claude Opus 4.6 is the one special case: with the `fast-mode-2026-02-01` beta header, the request succeeds, runs at standard speed, and reports `usage.speed` as `"standard"`. Your working calls were never fast.

Claude Models on Google Cloud (Anthropic managed) doesn't make that exception. There, the Claude Opus 4.6 request returns a `400` error even with the header. Either drop `speed` for that model, or move to one with fast mode on that platform, such as Claude Opus 5.5 or Claude Opus 5.6.